# Anatomy of a mixed search conversation, turn by turn

An application often holds some content before a user asks anything and fetches the rest on demand. The Claude Messages API accepts `search_result` blocks (citable content with a `source` and a `title`) through both routes in one conversation. The table traces a single `client.messages.create` call to `claude-opus-5-6`, with the custom search tool passed in `tools`, and names the Python SDK helper from `anthropic.types` that builds each piece.

| Turn | Role | Contents | Helpers |
| --- | --- | --- | --- |
| 1 | user | Pre-fetched search result plus the question | `SearchResultBlockParam`, `TextBlockParam` |
| 2 | assistant | The `tool_use` block that calls the search tool | `ToolUseBlockParam` |
| 3 | user | A `tool_result` holding another search result | `ToolResultBlockParam`, `SearchResultBlockParam` |

Turn 3 nests one helper inside another:

```python
ToolResultBlockParam(
    type="tool_result",
    tool_use_id="toolu_01A09q90qw90lq917835lq9",  # the id from turn 2
    content=[
        SearchResultBlockParam(
            type="search_result",
            source="https://docs.company.com/pricing",
            title="Pricing Plans",
            content=[TextBlockParam(type="text", text="Enterprise has custom pricing.")],
            citations={"enabled": True},
        )
    ],
)
```

Three rules hold the conversation together. The `tool_use_id` matches the `id` of the earlier `tool_use` block. Both search results set `citations={"enabled": True}`, because mixed citation settings are an error. A tool result that contains a search result contains nothing except search results; other block types there return a validation error.

Claude can then cite turn 1, turn 3, or both in the same answer. The reply arrives as consecutive text blocks: cited statements have a `citations` array of `search_result_location` objects, and a lead-in such as "Available plans:" has none.

Managed Agents differs. It accepts search results only in tool results, and its `agent.message` events don't include citations.